Two digits got swapped when a developer at a stock-photo captioning service typed a Google Cloud project number into a registration script. The slip surfaces the next morning, before any Claude workspace has been pointed at the bucket, and the developer goes looking for a way to patch the value.

The script registered a Google Cloud Storage bucket for customer-owned storage, part of Enterprise Frontier Safeguards (beta) on Claude Platform. That Admin API request created an External Storage, which is Anthropic's record of the bucket, and the bad number sits in the record's `provider_config`.

To change a `provider_config` field while no workspace uses the bucket yet, delete the External Storage and register the bucket again with the right values. A mistaken `bucket_name` or `region` is corrected the same way as a mistaken `project_number`. Later steps then use the `id` from the new response.